Claims adjusters at a pet-insurance company complain that opening a claim is slow. The Ruby backend already records OpenTelemetry spans (named, timed units of work in a trace), and its developer wants the time spent calling Claude to appear as part of the claim step it belongs to.

On Claude Platform, this link comes from nesting. When the Anthropic Ruby SDK is called from inside one of the application's own spans, the trace has three levels:

1. The application's span is outermost.
2. The SDK span sits inside it.
3. The Claude API span sits inside the SDK span.

```ruby
tracer.in_span("draft_claim_summary") do
  client.messages.create(
    model: "claude-opus-5-6",
    max_tokens: 1024,
    messages: [{role: "user", content: "Summarize this vet invoice."}]
  )
end
```

Here `tracer` is the application's own OpenTelemetry tracer. The tracer provider must be registered before the first call that should be traced.